**Porting a Claude Managed Agents prototype from Ruby to TypeScript. Do the client namespaces change names?**

They stay the same. In the Anthropic Ruby SDK and the Anthropic TypeScript SDK, and in the Python SDK as well, the beta Managed Agents namespaces are:

```
client.beta.agents
client.beta.sessions
```

Keep the `beta` segment, because Managed Agents support in the SDKs is beta. Matching namespaces are a starting point, but take the method signatures from the repository of the language you're moving to, here `anthropic-sdk-typescript` under `github.com/anthropics/`. Other languages write the path differently: Java and Rust use `client.beta().agents()`, Go uses `client.Beta.Agents`, and PHP uses `$client->beta->agents`.